**Comparison: five settings to raise in a Zoom RTMS bot**

The Zoom plugin's RTMS Bot guide, part of the partner-built plugin in Anthropic's knowledge-work-plugins repository, names five configuration values that can be increased when a Real-Time Media Streams (RTMS) bot misbehaves. Each one answers a particular symptom, and most apply only under a stated condition.

| Setting | Symptom | Guidance for increasing it |
|---|---|---|
| `webhook_wait_timeout_ms` | `waitForRTMSWebhook()` times out | The meeting starts later than expected |
| `keepalive_timeout_ms` | Connection closes with "Keep-alive timeout" | The network is congested |
| `keepalive_interval_ms` | Connection closes with "Keep-alive timeout" | The server is overloaded |
| `reconnect_max_attempts` | Bot reconnects multiple times, then gives up | For example, 5 instead of 3 |
| `reconnect_base_delay_ms` | Bot reconnects multiple times, then gives up | The network is slow |

The two keep-alive settings share a symptom and differ by cause. Congestion on the network points to `keepalive_timeout_ms`, while an overloaded server points to `keepalive_interval_ms`.

The two reconnection settings also share a symptom, but they control different things. `reconnect_max_attempts` limits how many tries the bot makes before quitting, and `reconnect_base_delay_ms` is the starting delay of its exponential backoff, in which the wait doubles with each attempt.

The webhook setting stands apart because it applies before any WebSocket is open. `waitForRTMSWebhook()` is the example bot's function that waits for Zoom's `meeting.rtms_started` webhook, and a longer wait is only one of the guide's remedies for its timeout. The guide also says to verify that RTMS was actually started, using the Zoom client or the REST API response, and to test webhook delivery with `curl -X POST YOUR_WEBHOOK_URL`.